Finance Agent is an external benchmark from Vals AI that evaluates models on research of SEC filings of public companies. Anthropic reported on February 5, 2026 that Claude Opus 4.6 was state-of-the-art on it at 60.7%, a 5.47% improvement from Claude Opus 4.5. Anthropic also reported a state-of-the-art result for Claude Opus 4.6 on TaxEval, another Vals AI benchmark, at 76.0%.